Once a survey has been built, the next jobs are gathering answers and examining them. Within Claude, a web link collector can be set up with `create_weblink_collector`, and the count, the responses themselves and a summary are available through `get_response_count`, `get_responses` and `get_response_summary`. The integration that supplies these four collection and analysis tools is the SurveyMonkey plugin listed in the Claude marketplace.